A consultant preparing a talk on AI tools for building apps remembers seeing a large speed multiple attached to one company that uses Claude. He needs to know the figure, the company, and who published the claim before he puts it on a slide.

The figure comes from Anthropic's customer case study on Lovable, a startup whose product turns plain-language descriptions into software. The case study's headline reads: "Lovable helps anyone create software 20x faster with Claude." The multiple is 20x, it concerns the speed of creating software, and the headline applies it to "anyone." On his slide, the consultant should quote the line as the headline claim of Anthropic's case study on Lovable.